Where does the setting for traced content go? A developer of a crossword-hint app in Java scrolls through the top-level tracing options for the Claude client and cannot see where to put it.

In the Anthropic Java SDK, the content mode for OpenTelemetry tracing is one level down, in the nested `traces` options of `OpenTelemetryOptions`. The code takes the existing `traces()` object, turns it into a builder, sets `contentMode(...)`, and hands the built result back through `.traces(...)`.

```java
var envOptions = OpenTelemetryOptions.fromEnv();
var client = AnthropicOkHttpClient.builder()
    .fromEnv()
    .openTelemetry(envOptions.toBuilder()
        .traces(envOptions.traces().toBuilder()
            .contentMode(OpenTelemetryContentMode.CONTENT)
            .build())
        .build())
    .build();
```

There are two `toBuilder()` calls: one on `envOptions` for the outer options and one on `envOptions.traces()` for the inner ones. Starting from `OpenTelemetryOptions.fromEnv()` keeps the options that `fromEnv()` read. The value `OpenTelemetryContentMode.CONTENT` is imported through `com.anthropic.core.opentelemetry.OpenTelemetryContentMode`.